**Architecture decision record: failover for conversations that contain Claude thinking blocks**

*Status.* Accepted.

*Situation.* A coding assistant runs on `claude-opus-4-8` through the Claude API with thinking, the reasoning Claude does before answering. Responses include thinking blocks, which we keep in the conversation history. We want a fallback to another model or another platform in the middle of a conversation.

*Options for a fallback model.* We limit ourselves to the Claude 4.x generation. Besides `claude-opus-4-8`, thinking is supported there by `claude-opus-4-7`, `claude-opus-4-6`, `claude-opus-4-5-20251101`, `claude-sonnet-4-6`, and `claude-haiku-4-5-20251001`.

*Options for a fallback platform.* Thinking is stable on the Claude API and also on Amazon Bedrock, Amazon Bedrock (bedrock-runtime), Claude Platform on AWS, Microsoft Foundry, and Claude Models on Google Cloud in both forms, Anthropic managed and Google managed.

*Decision.* On failover, we forward the history with its thinking blocks exactly as we received them. We write no filter that strips or rewrites blocks for the target.

*Reasons.* Passing thinking blocks to a different model or platform is allowed as long as they are unchanged. When the receiving model can't read a block, the API drops it, and the dropped block isn't billed. A filter of our own would duplicate that handling.

*Consequence we accept.* Reasoning may be lost. Only some switches preserve it, since unreadable blocks are dropped before the new model can use them. The assistant therefore must not assume that the fallback model has the reasoning from earlier turns, and we will check each planned pair of models before relying on continuity.